To make sure each investment team's context remains its own, a firm can keep skills and memory separate for every pod. Anthropic identifies this separation as the distinctive process of fundamental long/short and multi-manager firms using Claude. For their first work with Claude, it points these firms to the portfolio manager's morning brief, overnight earnings work and coverage models in Excel. The recommendations come from the guide "The AI Investment Firm."